**When would an admin actually use the Claude Enterprise sign-out call?**

Anthropic's Claude changelog entry of Nov 5, 2026 names two situations: a laptop goes missing, or an account looks wrong. In either case an admin of a Claude Enterprise organization can call the beta Admin API endpoint `POST /v1/organizations/users/{user_id}/sign_out`, which ends that member's sign-in sessions and trusted devices on every browser and device, along with their OAuth tokens for the organization. With a lost laptop, for example, the member's Claude sign-in session on that machine ends, and the member can sign in again right away. API keys, cloud sessions already running and scheduled routines aren't ended by the call and need a separate check.